Migration-driven hill-climbing is the case where `/claude-api hillclimb` is run because a developer wants to move to a newer Claude model and tune prompts for it. The loop still runs the eval, reads the failures, changes the codebase and runs again. What this case adds is a constraint on the proposals: each change should account for the new model's breaking changes and its behavioral shifts, so model migration guidance is read alongside the hill-climbing steps.